To find out why an installed Claude Code plugin isn't working, look where Claude Code reports plugin problems, with each message paired with a line of guidance. Start a session with `claude`, type `/plugin` at the Claude Code prompt to bring up the panel, and switch to the **Errors** tab. Most of the messages about installed plugins that fail to work come from that tab.